**Troubleshooting a Claude Office add-in deployment: symptoms traced to manifest keys**

Each symptom below can be the expected result of a key in a Claude Office add-in manifest built with the claude-for-msft-365-install plugin.

**A custom header never reaches the gateway.** Check its name in `inference_headers`, the JSON object of extra gateway headers. The add-in treats values as opaque but silently drops reserved names, which carry its own auth and protocol negotiation: `Authorization`, `x-api-key`, `Content-Type`, `Host`, `Content-Length`, `User-Agent`, `Cookie`, and anything matching `anthropic-*`, `x-amz-*` or `x-goog-*`.

**The Back button to Claude.ai sign-in is missing.** Any enterprise config key sends users to the enterprise connection screen and hides that button, under the default `allow_1p=0`. Setting `allow_1p=1` keeps it.

**A model disappeared from the picker.** `available_models` is an override, so users see only the listed models, in that order. Unlike the retired `disabled_models` / `additional_models` pair that it replaces, it has to name every backend model to keep. An unset or empty value leaves the picker unchanged.

**The web-search toggle is gone.** `web_search` in `disabled_features`, the list of locked features, removes the toggle and the native web_search and web_fetch server tools, whose queries otherwise egress to Anthropic's third-party search provider. Code execution keeps working. An in-network search tool attached through `mcp_servers` (customer-hosted MCP servers) is used instead while native search is off.

**A user was moved out of "Skip all permissions".** Listing `permission_mode.dangerously_always_allow` removes the "Dangerously always allow" button from approval cards, so the mode can't be chosen, and moves its users to "Accept all edits". If `permission_mode.accept_all_edits` is listed too, they go to "Ask before edits".